A diagram showing all the maps in an RPG Maker game and the connections between them is one output of the Claude plugin Living World Kit Lite for RPG Maker, published by oasis-b. It covers the game's full set of maps rather than a single one, and the slash command that draws it is `/world-map`.